**For Snapchat I need reports that I can slice up, not just totals. How far does the Social Ads by OG plugin go?**

The plugin's `snapchat-ads` component covers performance reports with breakdowns and attribution windows, according to its Claude marketplace listing. Reporting is one of several Snapchat areas in Social Ads by OG. The component also works with ad accounts, campaigns, ad squads and ads, including their delivery and review status. Creatives and media are listed too, as are audiences.